**The first of several tool calls raises, and the others still execute**

A Claude API response may hold multiple `tool_use` blocks, each a request to run a tool. To stop one bad call from blocking its neighbors, a hand-written Python loop handles exceptions block by block. It walks `response.content`, selects entries where `block.type == "tool_use"`, and invokes the application's dispatcher as `run_tool(block.name, block.input)`. When that raises, the loop records a result marked `is_error` and moves to the next block. The construct responsible is a per-call guard:

```python
try:
    result = run_tool(block.name, block.input)
except Exception as exc:
    ...  # append a tool_result with "is_error": True
```